**I run Claude Code in auto mode. I assume the classifier reads through an MCP server's skill before letting Claude load it?**

It doesn't. When Claude tries to load an MCP skill (a skill provided by an MCP server, supported from Claude Code v2.1.331) in auto mode, the classifier replaces most prompts and makes its decision without reading the skill.

In Manual mode or `acceptEdits` mode, you see a prompt instead. To be asked in auto mode too, use an ask rule, such as `Skill(mcp__docs__*)` for a server named `docs`, or the **Restrict to Always ask** option. A skill whose command you type at the prompt or send over Remote Control can load without approval.